Moving a Claude Opus 4.7 workload from the Claude API to Microsoft Foundry or Claude Platform on AWS leaves the model identifier unchanged. The same holds for Claude Models on Google Cloud, whether the Google managed or the Anthropic managed offering is used. All of these platforms name the model with one string, which differs from the prefixed forms that Amazon Bedrock uses:

```
claude-opus-4-7
```